**Rollout plan in three stages: sign-up from your Claude connector**

Signing in with Claude, currently a beta service, lets new users create an account with you while they add your connector in Claude. A team can stage the rollout like this.

**Stage one: prove the flow on a test server.** Deploy the changes there. Testing takes a browser with no login to your product and a Claude account that appears on the test app's **Test users** list, with an email address that has no account on that server. The stage is done when signing in with that account shows Claude's approval page, then any sign-up steps you have, then your permission screen, and when allowing access returns the tester to Claude with the connector connected. The tester also verifies that your privacy policy and terms came before account creation, and afterward removes the custom connector that was added for the test.

**Stage two: get the dialog box turned on.** The dialog box that offers **Continue with Claude** is off for your listing at this point. It stays off until you test it with your listing and ask Anthropic to turn it on, so schedule both the listing test and the request.

**Stage three: serve people who start in your product.** Some users sign in on your site first, and that sign-in doesn't add the connector to Claude. Give them a **Connect to Claude** button on the page that follows sign-in, linked to your listing:

```text
https://claude.ai/directory/connectors/SLUG
```

Substitute your listing's slug for `SLUG`.